A newly hired attorney at a hotel group inherited a department memo listing standard terms and fallbacks for both customer and supplier deals. He doesn't want to retype it as interview answers.

The cold-start-interview skill in the commercial-legal plugin, from Anthropic's claude-for-legal repository, checks for such a document before asking any playbook questions. It asks for a negotiation playbook, contract standards document or fallback positions memo, pasted or linked, and prefers one set at the team or department level. That document becomes the baseline, and his personal overrides are asked about separately.

Once he shares it, the skill has Claude read it, extract positions for each playbook category, note what is missing or ambiguous, and ask only about those gaps. Because his memo covers both sides, it is split into the sales-side and purchasing-side subsections at write time.